# Annotated request: a beta Messages API call, field by field

This body for `POST /v1/messages` on the beta Messages API uses placeholders for the model and the container ID.

```json
{
  "model": "<model>",
  "max_tokens": 1024,
  "container": "<container-id>",
  "billing_policy": {"type": "billing_policy", "bill_to": "self"},
  "messages": [
    {"role": "user", "content": "Give me a quick status line."},
    {"role": "system", "output_config": {"effort": "low"}}
  ]
}
```

**`container`** identifies a container for reuse across requests. The plain string shown here is one form. The other is an object with an optional `id` and an optional `skills` list, which names at most 20 skills to load in the container.

**`billing_policy`** is redundant in this request. `self` is the default and bills the calling organization as usual, exactly as if the field were omitted.

**The system message** carries no content, which is valid because its `output_config` has a field. `effort` says how much effort the model should put into its response, and it takes five values: `low`, `medium`, `high`, `xhigh` and `max`. Higher levels may bring more thorough analysis and take longer, so the author picked `low` for a short status line.

**`cache_control`** is absent from this example but is available at the same level as `model` and `messages`. Set there, it automatically applies a cache_control marker to the last cacheable block in the request, which spares the caller from placing that marker on the block by hand.